**`/verify` in Claude Code**

`/verify` is a bundled Claude Code skill that confirms a code change does what it should. It builds your project's app, runs it and observes the result, rather than relying on tests or type checks. The related `/run-skill-generator` skill can teach `/verify` how to build, launch and drive your project's app by writing a per-project skill.

```
/verify
```